Strong tool calling, reliable reasoning across many steps and consistent coding quality are what a model needs when an agent can see a user's entire stack, including how the software behaves at runtime rather than only its code. An Anthropic customer case study describes exactly this design in the architecture of Anything, the startup whose Claude-powered agent builds apps for people who do not write code.